**Q: I have `Bash(git *)` allowed in Claude Code, yet it still prompted me on a long command that included git. Bug?**

That's likely intended. In Manual mode, Claude Code asks before running a Bash command that it can't fully analyze, and an allow rule covering part of the command, such as `Bash(git *)`, doesn't skip that prompt. Manual mode also uses fail-closed matching, meaning that commands matching none of your rules require approval by default. There is one exception to the prompt for commands Claude Code can't analyze: sandboxed commands in auto-allow mode can run without it. Sandboxing gives Bash commands filesystem and network isolation and is configured with `/sandbox`.